A Python script that adds one range without losing the others can build its new list from what it just read. Anything absent from the submitted list gets removed from the organization's IP allowlist, so the script below copies the existing ranges, adds `2001:db8::/48`, and passes along the version from the read:

```python
import anthropic

client = anthropic.Anthropic()

allowlist = client.beta.organization.ip_allowlist.retrieve()
new_ranges = [*allowlist.ip_ranges, "2001:db8::/48"]

updated = client.beta.organization.ip_allowlist.update(
    ip_ranges=new_ranges,
    ip_ranges_version=allowlist.ip_ranges_version,
)
print(f"version: {updated.ip_ranges_version}")
```

These two methods are the Anthropic Python SDK's interface to the Claude Admin API's beta IP allowlist endpoints.